Explicit self-verification is a recommended part of any prompt for a long-running Claude Fable 5 task. It means stating in the prompt that the model must check its own work, instead of leaving that step implied. The checking itself is best assigned to verifier subagents, which are separate agents that begin with fresh context. They tend to outperform self-critique, in which the agent that did the work also judges it.